**Worked example: saving a file that a Claude Skill generated**

Suppose a request using Claude's Skills feature has returned `response`, and the goal is to get the generated document onto disk. The steps follow the CLAUDE.md of the Skills cookbook in anthropics/claude-cookbooks.

First, find the file. Skills generate files and return `file_id` attributes, but the response is structured differently from a standard Messages API response. The IDs sit at `bash_code_execution_tool_result.content.content[0].file_id`. The cookbook's `file_utils.py` has a helper that handles this beta structure, alongside a `download_all_files` helper.

```python
from file_utils import extract_file_ids, download_all_files
file_ids = extract_file_ids(response)
```

Second, with one ID held in `file_id`, look up the file's information. `client.files.retrieve_metadata(file_id)` returns a `FileMetadata` object whose fields are `id`, `filename`, `size_bytes`, `mime_type`, `created_at`, `type`, `downloadable` and `expires_at`. The size is in `size_bytes`; asking for `size` raises `'FileMetadata' object has no attribute 'size'`.

```python
metadata = client.files.retrieve_metadata(file_id)
print(f"Size: {metadata.size_bytes} bytes")
```

Third, download the file and write it to a location held in `path`. The method is `client.files.download()`, not `client.files.content()`. It is generally available in SDK 2.x, and `client.beta.files` still works.

```python
file_content = client.files.download(file_id)
with open(path, 'wb') as f:
    f.write(file_content.read())
```

The `.read()` call is needed because the download is a `BinaryAPIResponse`. Writing `file_content.content` instead fails with `'BinaryAPIResponse' object has no attribute 'content'`.